# Moving a hand-written streaming loop onto the Python tool runner

Teams that began with their own `while True` loop around `client.messages.stream()` in the `anthropic` Python SDK can often retire it. The SDK offers two ways to stream while Claude uses tools. One is the tool runner, `client.beta.messages.tool_runner(..., stream=True)`, which calls your functions for you. The other is the manual loop, which is meant only for code that does not use the runner and still needs per-token streaming with tools. Four things change in the move.

**The eager flag relocates.** Eager input streaming delivers a tool's arguments while Claude is still generating them. The manual loop enables it with a key in every user-defined tool definition:

```python
{"name": "write_file", "eager_input_streaming": True, ...}
```

A runner tool gets the same behavior from its decorator, `@beta_tool(eager_input_streaming=True)`.

**Iteration gains an outer level.** Previously you opened a stream yourself for each request. Now the runner hands you a stream for every turn, and you read its events in an inner loop:

```python
for stream in runner:
    for event in stream:
        print(event.type)
    message = stream.get_final_message()  # this turn, accumulated
```

**The exception guard widens.** Tool-input JSON that cannot be parsed raises `ValueError` while a stream is being iterated. In the manual loop, `try`/`except ValueError` enclosed the stream, since guarding only the final-message read misses the error. With the runner, it encloses the whole `for ... in runner` loop.

**The pause branch can go, depending on version.** A manual loop has to append a `pause_turn` response and re-send it. From `anthropic` 1.1.0 the runner resumes `pause_turn` without your help, so confirm the installed release before deleting that logic. A text answer that gets truncated is simply returned as the final message.